I figured the Vibe.co connection would have one general tool for fetching audiences. Is that how it's set up for Claude?

No. The Vibe.co connection splits audience listing across six tools, each named for a kind of audience:

```
list_crm_audiences
list_company_list_audiences
list_firmographic_audiences
list_lookalike_audiences
list_url_matching_audiences
list_public_audiences
```

All six appear in the Tools list on Vibe.co's Claude marketplace page. Vibe.co is a self-serve streaming TV platform, and the same page names its targeting options as CRM lists, website visitors, lookalikes, B2B company lists and Walmart Audiences.